**`could not lock config file .git/config` in Claude Code**

`could not lock config file .git/config` is the error that Git gives when a command in Claude Code's Bash sandbox tries to change the repository's configuration file. Commands such as `git config` and `git remote add` write to `.git/config`, and the sandbox treats that file as a protected path, where a sandboxed write can fail. Run these Git commands in a terminal outside Claude Code.